A piano-tutoring chat in Java puts a long syllabus at the start of every Claude request. The developer marked it for caching and now compares requests by eye, turn against turn, to investigate how the cache behaves.

Cache diagnostics give this job a request setting. The feature is non-beta, so the Anthropic Java SDK sends it with `client.messages()`, through `.diagnostics(...)` and a `DiagnosticsParam`. The syllabus block is marked with `CacheControlEphemeral`. The first turn has no earlier message and passes a cast `null`, while later turns pass the id of the previous response:

```java
// first turn
.diagnostics(DiagnosticsParam.builder().previousMessageId((String) null).build())

// later turns
.diagnostics(DiagnosticsParam.builder().previousMessageId(previous.id()).build())
```

The `(String)` cast is needed on that first turn, because a bare `null` makes the call ambiguous.